Some Claude Desktop sessions run a plugin without its `hooks` directory, so a deny or ask rule placed there would be missing from them. This matters when relocating a hook to keep its approval in **Auto mode**, where, from version 19.9903.1, hooks in a skill, slash command, or sub-agent header can't approve tool calls. If the hook does both jobs, split it: relocate just the part that approves, and leave the denying or asking part in the frontmatter's `hooks` key.